**Troubleshooting access problems with a Sign in with Claude OAuth app**

These entries apply to sign-up from your connector, in which Claude offers **Continue with Claude** to people adding a connector. Signing in with Claude is in beta. **Who can link** is a setting on the OAuth app's **Settings** tab in the Claude Console.

**Symptom: Claude's approval page reads "Can't sign in to" followed by your app's name.**
Cause: **Who can link** is limited to your organization, and the person is outside your Claude Console organization.
Fix: Open the app to other people. For an app that Anthropic has approved, anyone can sign in after a few minutes. For an unapproved app, sign-in works only for test users until approval.
Caution: Opening an unapproved app takes sign-in away from members who aren't test users. Up to 10 of them can be kept as test users if you add them in the same save.

**Symptom: A tester can't sign in, and Who can link reads Test users only.**
Fix: Put the tester's email address on the app's **Test users** list.

**Symptom: The connector doesn't show in the Console, or it has no test button.**
Check your own access first. One Claude account needs both Console Admin and a role that manages the listing. Next, examine the listing, which must be published, be **Verified**, and have no more than one server address. Finally, confirm that **Authentication requirement** is **Always required** and that the connector displays no form in Claude before connecting.